An admin writing a handler that serves per-user settings to the Claude for Office add-in needs to know what will arrive. One header is guaranteed: `X-Claude-User-Agent: claude-<app>/<version>`. A second, `Authorization: Bearer <entra_token>`, is conditional and is sent only if `entra_sso=1` is set in the manifest. The method is GET, and the add-in uses the configured address without altering it. Anthropic's claude-for-msft-365-install plugin calls this handler the bootstrap endpoint, and its address is `bootstrap_url`.

```
GET <bootstrap_url>
```